Aiko manages her company's Claude organization and wants logins to expire sooner, including those on the servers that engineers reach through Claude Desktop's SSH sessions, which run Claude Code on a remote machine.

The setting is **Shortened session length**. At claude.ai, she opens **Organization settings > Organization and access** and sets it under **Security**. Desktop's Claude Code sign-in on a remote machine lasts up to 30 days, or this session length if it is shorter.

Two limits apply. The setting doesn't shorten the separate sign-in of Desktop's Code tab, which lasts up to 30 days and which an SSH session can also run on. It also caps new sign-ins, so it may leave one already made at its full length. To end an existing sign-in, Aiko signs the member out with **Sign out everywhere** on the **Members** page.